Access Transparency, the Claude Platform feature that records when Anthropic personnel access covered data, turns on when Enterprise Frontier Safeguards (EFS) is enabled for a workspace. Its coverage can be incomplete for an existing workspace that already carries traffic. In that case some requests can stay uncovered by Access Transparency, and they can remain so for as long as they're kept.